A freelance copywriter has been given access to a client's Notion workspace and isn't sure which words will turn up the rules for how the client writes. Tribe AI's Brand Voice plugin for Claude Cowork lists Notion queries in its discover-brand search strategies, sorted into three groups. Direct brand searches are "brand guidelines", "style guide", "brand voice", "tone of voice" and "messaging framework". Sales and marketing content is found with "pitch deck", "sales playbook", "email templates", "value proposition" and "competitive positioning". Operational brand content is found with "brand update", "rebrand", "launch messaging", "press release template" and "social media guidelines". Working through all three groups takes the copywriter past the formal guides and into the sales decks, templates and launch documents as well.